Before picking a new limit for a Claude Managed Agents session paused at its cap, read how much list cost it has consumed; the `session.usage` event that precedes the pause's final idle reports that as `list_cost`. Any amount exceeding the consumed figure qualifies, whether it lands above or below the earlier cap. Once the platform accepts the change, the paused work picks up on its own. The change itself is an update to the session's `budget`.